`mcp-proxy` is the proxy in the Claude Enterprise MCP tunnel stack, and it needs a server certificate issued by a certificate authority (CA) that the tunnel trusts. The stack includes a setup component that can create both the certificate and the CA. That component then adds the CA through the tunnel certificate API, using a setup token from an Owner. The tunnel certificate API is in beta.